Platform engineer Samir supports forty developers who use Claude Code Desktop. He keeps a wiki page listing which permission modes the organization allows, and it goes stale whenever another administrator changes one without telling him.

He can update the page from the Compliance API activity feed instead. `GET /v1/compliance/activities` returns `claude_organization_settings_updated` activities, whose `updates` array uses a separate type for each Claude Code Desktop mode setting. `claude_code_desktop_bypass_permissions_enabled` records a change to the bypass-permissions mode setting, and `claude_code_desktop_auto_permissions_enabled` records a change to the auto-permissions mode setting. In both, `current_value` and `previous_value` are booleans or null.

```json
{
  "type": "claude_code_desktop_auto_permissions_enabled",
  "previous_value": false,
  "current_value": true
}
```

Because the two modes are reported under different types, Samir's job needs to check for both names.